**Q: I run Claude Code headless with `--output-format stream-json` and also through the Agent SDK. How do I detect that fast mode ran out of usage credits when there's no UI?**

Watch the message stream for a `system` message with subtype `notification`. In non-interactive mode with `--output-format stream-json`, and through the Agent SDK, Claude Code emits the text "Fast mode disabled · Out of usage credits" that way.

Expect repeats: the message arrives once per turn for as long as you're out of usage credits. Despite the wording, fast mode stays on in these sessions, whereas an interactive session turns it off. Each rejected fast mode request is retried at standard speed and pricing with no cooldown, so the run keeps going.